**Is a team pricier than one session?**

*I figured splitting a job across Claude Code teammates would use about the same tokens, just spread out. Should I use agent teams for everything?*

No, and the token count is not the same. An agent team consumes significantly more tokens than one Claude Code session, since every teammate carries a separate context window, and usage climbs with how many teammates are active. Choose by the kind of work. Research, review, and building new features usually justify the added tokens. Routine tasks are more cost-effective in a single session. The feature is also experimental and disabled by default, so you'd need `CLAUDE_CODE_EXPERIMENTAL_AGENT_TEAMS=1` to try it at all.